**One Bash failure no longer cancels the rest of a batch**

Suppose Claude Code issues three tool calls together and the Bash command among them fails. The other two are not cancelled, and every tool reports its own result separately. Earlier versions cancelled the sibling calls in that situation. The fix to parallel tool calls came in release 2.1.161, dated June 2, 2026.